**Testing whether Claude Code follows a saved rule**

To check that a written rule takes hold in Claude Code, add a correction you often repeat to the project's memory file, open a fresh session and request work the rule applies to, then see if Claude complies. Trimming helps too: drop every line that a new teammate wouldn't need to hear from you. These steps are a way to refine a CLAUDE.md that the `/init` command generated.